**Claude account and Claude Console account**

A Claude account is for using Claude at claude.ai, while a Claude Console account is for accessing the Workbench and the Claude API. One person can have both. They are separate accounts, although the same email address can be used for each, so a second address isn't needed in order to hold the two together.